"Which of these keywords can stay?" asks a developer at a craft brewery, looking at the JSON schema file for batch records. She wants `claude-opus-5-6` to turn brewers' free-text logs into that shape, and she has been deleting keywords one at a time to see what gets accepted.

The feature she needs is structured outputs on the Claude API, which makes the response follow a JSON schema sent with the request. The structured outputs schema rules define which JSON Schema features it supports, so she can check the file against them. Unsupported features return a 400 error and must be removed. Keywords outside JSON Schema, such as OpenAPI's `nullable`, must go too, and every object needs `additionalProperties` set to `false`.

In the Ruby SDK, `client.messages.create` takes the cleaned schema like this:

```ruby
output_config: {
  format: {
    type: "json_schema",
    schema: {
      type: "object",
      properties: {
        batch_name: { type: "string" },
        dry_hopped: { type: "boolean" }
      },
      required: ["batch_name", "dry_hopped"],
      additionalProperties: false
    }
  }
}
```